Before anything else, an agent that uses retrieval-augmented generation (RAG) needs somewhere to draw knowledge from. The March 14, 2024 Claude Cookbook tutorial "Claude RAG agents with LangChain v1" meets that need with version 2 of the AI ArXiv dataset from Hugging Face Datasets. Two forms exist: the raw data under `jamescalam/ai-arxiv2`, and a version already divided into chunks of text. The tutorial picks the chunked one, whose identifier is `jamescalam/ai-arxiv2-chunks`.